To set up persistent cross-session memory in Claude Managed Agents (beta), a developer sends a `name`, `description` and `metadata` in a `POST` to `/v1/memory_stores`, the operation called CreateMemoryStore. Finding existing stores uses a `GET` on that same path. The listing can be bounded by creation time with `created_at_gte` and `created_at_lte`, and `include_archived` governs whether archived stores appear. That listing operation is named ListMemoryStores.